**Q: Our rotation code doesn't have the Slack client secret or client ID loaded. Must I fetch the whole original OAuth config again just to rotate a Managed Agents vault credential from Java?**

Anthropic's Java SDK example of rotating an MCP OAuth credential doesn't resend that config. Its call to the beta method `client.beta().vaults().credentials().update` supplies the vault ID and three changed values: the new `accessToken`, the new `expiresAt` and the new `refreshToken`.

```java
var auth = BetaManagedAgentsMcpOAuthUpdateParams.builder()
    .accessToken("xoxp-new-...")
    .expiresAt(OffsetDateTime.parse("2026-05-15T00:00:00Z"))
    .refresh(BetaManagedAgentsMcpOAuthRefreshUpdateParams.builder()
        .refreshToken("xoxe-1-new-...")
        .build())
    .build();
```

Five values from creation time are absent from that example: `mcpServerUrl`, `tokenEndpoint`, `clientId`, `scope` and the client secret. They appear only when the credential is first added to the vault, which is where Claude Managed Agents stores MCP server credentials.